IG Group's HR function uses Claude to help managers align with performance management approaches. Claude generates feedback templates and suggests effective language for different scenarios. Olga Pirog of IG Group said in Anthropic's case study that several executive committee members use Claude to streamline performance reviews and find it helpful because it handles nuances well and saves time while maintaining a high quality bar.